# Adding a parameter to an existing Claude tool: the edits in Go, Java and C#

The tool runner, a beta feature of Anthropic's SDKs, executes your tools when Claude calls them and manages the request/response cycle. Suppose `calculate_sum` accepts `a` and `b`, and you now want a mandatory third number, `c`. The edits depend on where each SDK gets the tool's JSON schema.

**Go.** Extend the handler's input struct. The SDK reflects on the struct and its `jsonschema:` tags, so the regenerated `input_schema` gains an `"integer"` property `c`, and `"required"` grows from `["a", "b"]` to `["a", "b", "c"]`.

```go
type CalculateSumInput struct {
	A int `json:"a" jsonschema:"required,description=First number"`
	B int `json:"b" jsonschema:"required,description=Second number"`
	C int `json:"c" jsonschema:"required,description=Third number"`
}
```

The handler then reads `input.C`. Had the new argument been optional, the model to follow is `Unit` in Anthropic's weather struct, which sits beside the required `Location`:

```go
type GetWeatherInput struct {
	Location string `json:"location" jsonschema:"required" jsonschema_description:"The city and state, for example, San Francisco, CA"`
	Unit     string `json:"unit,omitempty" jsonschema:"enum=celsius,enum=fahrenheit,description=Temperature unit"`
}
```

**Java.** Add a public field to the input class and describe it with `@JsonPropertyDescription`. If the class-level `@JsonClassDescription`, which describes the tool, still says "two numbers", update it. The function receives a parsed instance of the class, so `input.c` is available.

```java
@JsonPropertyDescription("Third number")
public double c;
```

**C#.** In Anthropic's C# pattern the schema is handwritten in the `BetaTool` assigned to the `BetaRunnableTool`'s `Definition`, so three places change: the `Properties` dictionary, the `Required` list, and the `Run` delegate, which fetches arguments by key.

```csharp
// new entry in InputSchema.Properties
["c"] = JsonSerializer.SerializeToElement(new { type = "number" }),

// InputSchema.Required
Required = ["a", "b", "c"],

// inside Run
var c = toolUse.Input["c"].GetDouble();
```